Sign-in keeps failing when Hana tries to connect her recipe-planning service to Claude, and she can't tell whether her own login setup is at fault. She wants to exercise that setup without Claude in the loop.

The MCP Inspector is the tool for that: it lets developers validate an MCP server's auth flows outside Claude. An MCP server is the service that gives Claude access to a product or data, and its auth flow is how users are let in, for example by signing in with their own account through OAuth 2.0. The Inspector is documented at modelcontextprotocol.io/docs/tools/inspector. It belongs to the Model Context Protocol's own resources rather than to Claude's client, and Claude's OAuth client differs from the generic MCP specification in a few places. Hana therefore still needs to test against the real Claude client by adding her server as a custom connector.